A colleague's old template for keyless Claude API access arrives at a sheet-music transcription startup with two settings already filled in: one opening the rule to every workspace, another naming a token audience. The new developer's pipeline deploys to a single workspace and hasn't customized its tokens.

Both settings can go. On a Workload Identity Federation rule, which lets a workload trade its identity token for short-lived access, `workspace_id` is preferred over `applies_to_all_workspaces`. The broad setting fits only when the rule must apply to every workspace in the organization. The `audience` field is needed only when workloads mint tokens with a custom audience.

In Anthropic's Terraform provider, the developer leaves out `audience` and ties the `anthropic_federation_rule` to one workspace:

```hcl
workspace_id = anthropic_workspace.research.id
```